**Deadline-day portal traffic and missed submissions**

Traffic on a submission portal on the day of the deadline causes applicants to miss submissions, and it does so repeatedly. An applicant who misses the deadline this way has no appeal. For that reason, grant and RFP responses should go in ahead of time, according to the grant-rfp-writer skill that Anthropic ships in its Small Business plugin.